# Troubleshooting: `ultrathink` is not rainbow-colored in Claude Code

**Symptom.** You start a new turn with `ultrathink` in the prompt, and the word stays plain text.

**Background.** The keyword can do two things. Placed anywhere in a prompt, it makes Claude Code add an in-context instruction that requests deeper reasoning for that turn, and the session's effort setting stays as it was. It can also lift that turn to the `xhigh` effort level, but only when typed in certain places:

- the terminal prompt, on Claude Code v2.1.311 or later
- VS Code's chat box, on v2.1.316 or later
- a local session in the desktop app's Code tab, on v2.1.316 or later

In the terminal, rainbow coloring means that the word can raise the turn. VS Code colors it as well.

**Fixes to try.**

1. Check the word itself. "think", "think hard" and "think more" are not keywords and are passed through as ordinary prompt text.
2. Retype `ultrathink` outside quotes, brackets, a path or a command, and make sure that the prompt does not begin with `/`.
3. If the `CLAUDE_CODE_EFFORT_LEVEL` environment variable holds a level below `xhigh`, unset it.
4. If your own `maxEffortLevel` setting caps effort lower, raise it to `xhigh` or above. An organization's effort limit has to be raised by an organization admin.
5. Run `/model` and switch to Opus 5.5 or later, Sonnet 5.5 or later, Haiku 5.5, or Fable 5.1 or later.

**When the keyword cannot raise the turn.** This is the case, for example, before Claude Code v2.1.347 on Amazon Bedrock, Google Cloud's Agent Platform, or a Claude apps gateway. Set the effort level to `xhigh` yourself:

```
/effort xhigh
```